Daniel, a cloud engineer at a game studio, is tracing a build problem and needs to know whose AWS permissions an AI assistant's session was working under. He wonders what the API response will tell him.

In the beta Claude Managed Agents API for Amazon Bedrock, this is the execution identity: an AWS IAM role that a session runs as. API responses show it as `BetaManagedAgentsBedrockExecutionIdentity`, whose one form is the `BetaManagedAgentsAWSRoleExecutionIdentity` object with two fields:

```
type: "aws_role"
role_arn: string
```

The `type` field is always the literal `"aws_role"`, and `role_arn` holds the IAM role's ARN. Daniel reads `role_arn` to find the exact role the session ran as. In requests, the corresponding type is `BetaManagedAgentsAWSRoleExecutionIdentityParams`.